After a developer left a podcast transcription company, the team removed him from its Claude Console organization and assumed that every key he had handled was dead. A week later, one of those keys was still making successful Claude API calls.

It was a workspace API key. Workspace API keys continue to work when a user is removed from the organization, so removal alone does not disable them. Personal keys behave differently and stop working along with their user.

The team's offboarding script needs an extra step. The Admin API, which manages organization resources programmatically, can read existing keys, rename them, and change their status. The script can read the keys and change the status of any that should be retired. A replacement must be created in the Claude Console, because the Admin API cannot create keys. The script should also check that each access-removing request succeeds, as a failure leaves the access in place.